**Q: I'm sketching a game show layout for Zoom and want clickable app content over the video. A colleague said I only get one such overlay at a time. True?**

Your colleague is correct. The Zoom Apps SDK method `drawWebView` embeds your app's webview as an interactive overlay, and only one webview is allowed per rendering context, the context opened by `runRenderingContext`. Placement is set with `x`, `y`, `width`, `height` and `zIndex`, the stacking order. The Zoom plugin's immersive-mode guide in Anthropic's knowledge-work-plugins repository gives this example, which puts the overlay on top of everything else:

```javascript
await zoomSdk.drawWebView({
  x: 400, y: 600,
  width: 480, height: 100,
  zIndex: 2  // On top of everything
});
```